**Validating a plugin marketplace (Anthropic TypeScript SDK, beta)**

A validation report for a plugin marketplace, typed `BetaPluginMarketplaceValidationReport`, can come from either of two POST endpoints under /v1/organizations/plugin_marketplaces. The archive route ends in `/validate_archive` and the repository route ends in `/validate_repository`. In the Anthropic TypeScript SDK, the corresponding beta calls are `client.beta.organization.pluginMarketplaces.validateArchive` and `client.beta.organization.pluginMarketplaces.validateRepository`, and the report type is the same for both.

```ts
const archiveReport = await client.beta.organization.pluginMarketplaces.validateArchive({ ...params });
const repoReport = await client.beta.organization.pluginMarketplaces.validateRepository({ ...params });
```